**Why the refresh retry deadline is 4 seconds**

Two constraints bound a retry of a Linked billing token refresh (Claude Platform OAuth, beta). It must reach `auth.claude.com` no more than 30 seconds after the refresh token was replaced, and it must never follow a read timeout. Anthropic's sample allows 10 seconds for an answer and 2 for connecting, so by the time a read times out, a 4-second retry deadline has already passed. In Python the values are:

```python
REQUEST_TIMEOUT = httpx2.Timeout(10, connect=2)
SECOND_REQUEST_DEADLINE_SECONDS = 4
```